**Q: Does the Azure region matter for a vault holding our Claude encryption key? And what should I note down from the vault?**

Region affects latency. For the lowest latency with Claude customer-managed encryption keys (CMEK), use an Azure Key Vault in `northcentralus` or `eastus2`.

Before creating a key, inspect the vault with `az keyvault show` in the Azure CLI or Cloud Shell. Two values from it need copying, the vault URI (`properties.vaultUri`) and the tenant ID (`properties.tenantId`):

```bash
az keyvault show --name <your-vault-name> \
  --query "{uri:properties.vaultUri, tenantId:properties.tenantId}"
```

Save `uri` and `tenantId` from the output. The person who adds the key in Claude Platform or Claude Enterprise needs both of them, along with the key name.